Every call blocks until something answers it, so a mock built from a `custom` tool with stubbed replies is the wrong choice for an agent running on an unattended schedule. The same technique has a place when the founder is present, since it helps shape tool-call behaviour as they watch. Anthropic's launch-your-agent skill for Claude Code, which builds agents on Claude Managed Agents, gives both judgments about its custom-tool mock.